**My Claude Code mod forks off a tiny side job, and I'd rather it not run at the session's high effort. Any way to turn that down for just the fork?**

There is, starting with Claude Code 2.1.318, which added an `effort` option to a mod's `$.model.fork`. With that option, a quick side job can run at `low` regardless of the effort level the session itself is using. A session at a higher level does not force the forked job to match it. To confirm what happened, look at the result of the fork: it reports the effort that was sent.